**Q: Is there a way to control the geography where the model runs for a Claude Managed Agents agent, and can it differ between sessions?**

Yes to both. Claude Managed Agents (beta) lets you pin where model inference runs, which is its setting for data residency. Set `model.inference_geo` on the agent, meaning the `inference_geo` field inside the agent's `model` configuration.

A single session can also override the value, so you don't need a second agent to use a different geography for one run. Make that change through the per-session override of agent configuration. Passing `model` as a top-level field to `sessions.create()` is the wrong route, because `model` is a field of `agents.create()`.